**SMTP requirements for self-hosted Claude Managed Agents alerts? I assumed port 465 would be fine.**

Port 465 won't work: a self-hosted Claude Managed Agents server connects only with STARTTLS, and it doesn't start if `mail.port` is set to `465`. Your SMTP server has to meet these conditions:

- It offers STARTTLS.
- Its certificate is one that your Claude Managed Agents server trusts, and it matches the value of `mail.host`. You can make the server trust your own certificate authority.
- Your server reaches it directly on port 587, unless you configure another port.

The default port is `587`. To use a different one, set `mail.port` in the settings file, and keep the port number out of `mail.host`.